**Removing a Claude Code session for good in VS Code**

To get rid of a saved conversation in the Claude Code VS Code extension, first confirm that you're on Claude Code v2.1.339 or later with the **New Look** setting turned on. The session must not be open in a chat. Be sure you no longer need it, because there's no way to reverse the deletion. Then right-click the session in the sessions list and choose **Delete...** from the menu.